Overflowing the context window on the Claude API has visible consequences. Input that is too big by itself gets a 400 `invalid_request_error` on every model, and on Claude 4.5 models and newer, output that reaches the limit ends with `stop_reason: "model_context_window_exceeded"`. Staying within the limits starts with knowing the approximate size of what you are about to send. Claude Platform's tool for estimating that ahead of time is the token counting API.